WisdomAI is a plugin listed in the Claude marketplace under the tagline "Trustworthy answers from your governed enterprise data." Its listing calls it "the enterprise data harness inside Claude," where the harness is the component that applies data access and business definitions at runtime. The listing aims the plugin at complex analytical questions whose answers must have three qualities: they have to be deterministic, traceable and consistent.